An employee who already uses Claude Free, Pro or Max under a work email address and now wants a Team plan can start from that account. After signing in, the employee goes through the steps for creating the Team, which are found at claude.ai/upgrade. All three individual plans use this same upgrade path.